**Worked example: three variants for an AC tune-up campaign**

The ad-manager skill in Anthropic's Small Business plugin illustrates its method with a made-up company, Okonkwo Mechanical, running a spring tune-up campaign. The owner, Ray, has a voice profile of short sentences and contractions, with "the work" instead of "solutions" and never "reach out."

The skill has Claude draft three variants per ad slot and state the one thing each tests. These are the example's headlines:

```
Variant A — tests the offer
  Headline:  USD 89 AC Tune-Up Before the First Hot Week

Variant B — tests the angle (fear of the July breakdown)
  Headline:  Nobody Wants To Call Us In July

Variant C — tests the format (question, shorter)
  Headline:  When Did You Last Have The AC Looked At?
```

Variant A is about what is promised. Variant B changes the reason to care, which in this method is usually a different pain. Variant C changes the form, here to a shorter question.

The skill's structure for local service ads has four parts: say who the ad is for in their words, name the specific problem, say what happens next as a real and small step, and give one call to action rather than three. All three example ads end with a single call to action, "Book a time." The skill also keeps body copy under 40 words on most placements, because people are scrolling.

Variants A and C both quote USD 89, so the landing page matters. The skill says an ad must match the page it leads to, and that a USD 89 promise landing on a page with no price is the fastest way to waste a budget.